The example run in the Claude Cookbook Wolfram Alpha recipe (April 3, 2024, Python code with `MODEL_NAME = "claude-haiku-5-5"`) began with the question "What are the 5 largest countries in the world by population?" The initial response had stop reason `tool_use`. Its content held a text block first and then a `tool_use` block naming `wolfram_alpha`. The printed tool input repeated the question word for word:

```json
{
  "search_query": "What are the 5 largest countries in the world by population?"
}
```